Tomás tutors chemistry students and uses Claude on the Free plan. A colleague on Max describes how Claude remembers things from her chats, and Tomás assumes the newer version of that is reserved for paying customers. He considers upgrading just to get it.

He doesn't need to upgrade for that reason. Claude's improved experience for memory from chats is available on all plans: Free, Pro, Max, Ultra, Team, and Enterprise. A small number of users on those plans still have the older, legacy memory experience, so two people may see different settings.

Tomás can check his own account. If he finds Settings > Memory, or a "Generate memory from chats" setting in Settings > Your Claude in the updated Settings layout, he has the new experience. Memory in Settings > Capabilities, or a "Generate memory from chat history" setting in the updated layout, means he has the legacy one.